A Go developer building a travel-planning chat wants to see every tool run from one customer's chat together. His workaround is a log prefix that he adds by hand inside each tool.

The OpenTelemetry attribute for this is `gen_ai.conversation.id` on Claude's tool spans. In the Anthropic SDK's Messages tool runner, the loop that runs his tools, it holds the conversation ID that he passes as an option. Without the option, the attribute is absent.

| Name of the option | Language |
| --- | --- |
| `conversation_id` | General name |
| `conversationId` | TypeScript, Java, PHP |
| `ConversationId` | C# |
| `option.WithOpenTelemetryConversationID()` | Go |

In a Managed Agents session, the attribute is the session thread ID. The spans that the Claude API emits for a Messages API request don't have it, so server tool spans on that API can't be filtered by it.